An auction house's valuation assistant on `claude-opus-5-6` has a slow price-history lookup. The backend reads a timestamp from Claude's paused response and always replies before it, yet the scripts keep reporting timeouts.

```json
"container": {"id": "container_xyz789", "expires_at": "2026-01-20T14:30:00Z"}
```

With programmatic tool calling on the Claude API (code execution tool `code_execution_20260120` or later), `expires_at` is a short rolling value, and it is easy to misread in two ways. It is not the deadline for a tool result: the pending call times out about 4 minutes after Claude's code makes it, raising a `TimeoutError` in the code, and `expires_at` falls later than that. It also does not report the container's lifetime, which ends 30 days after creation.

The backend should drop `expires_at` from both calculations, return lookups well inside the 4-minute window, and count the 30 days from the container's creation.